**Q: I assume the summary in a portfolio-rebalance-review run will tell me if a client's numbers look high or healthy. Right?**

A: No. In the portfolio-rebalance-review skill of Anthropic's Claude for Financial Advisors plugin, the Executive Summary is three or four sentences written for the advisor. It says where the household stands against its reference, such as IPS targets or a model portfolio, and names the one or two differences that matter most. Each difference is framed as within or outside that reference, never as good or bad. When a figure has no reference to measure it against, the summary reads "no stated reference on file". The skill rules out calling such a figure "typical" or "high".